**Our CI job counts tokens using a federated token, with no API key anywhere. Does the runner's IP still have to be on the Claude Platform allowlist?**

Yes. Token counting is a covered endpoint, and the credential type makes no difference. A Claude Platform IP allowlist (beta) checks a request's public address whether it authenticates with an API key or with a Workload Identity Federation token, the short-lived token used in place of a key. That holds for six Claude API endpoints: Messages, Message Batches, Token counting, Models, Files, and Skills. If the runner's address is outside the list, its requests to those endpoints are rejected, so add the address its traffic leaves from.